Anthropic's article "Fix software bugs faster with Claude" (October 28, 2025) advises pasting cryptic error logs into Claude and asking for "probable root causes ranked by likelihood." According to the article, Claude identifies patterns in the error data and highlights the specific service, configuration change or code path that is responsible. The team then gets an action item such as "check rate limiting in auth service" instead of "investigate API failures." The model that the article names for Claude.ai is Claude Sonnet 4.5.